The `notes` array in the example metadata for Step 3 of Anthropic's clinical-trial-protocol skill labels the protocol a draft for planning purposes. It also names what remains outstanding: review by a biostatistician, approval from the IRB (institutional review board), feedback from the FDA and completion of sponsor TBD items. The example belongs to `waypoints/02_protocol_metadata.json`, and these entries are excerpted from it:

```json
"notes": [
  "DRAFT for planning purposes",
  "Requires biostatistician review",
  "Requires IRB approval",
  "Requires FDA feedback",
  "Sponsor TBD items require completion"
]
```